**Q: I'm new to all this. We have a Business Associate Agreement (BAA) with Anthropic and want to use models like Claude Fable 5 while staying inside it. What are our options?**

Claude Fable 5 belongs to a group called Covered Models, which require 30-day data retention. Three routes give you access to them under Anthropic's BAA:

1. The HIPAA-ready API.
2. Chat on a HIPAA-ready Claude Enterprise plan.
3. Claude Code (local mode) and Cowork (local mode) on a HIPAA-ready Enterprise plan.

The third route has two conditions. The HIPAA configuration must be applied to both products, and zero data retention (ZDR) must be off for Claude Code. All three routes also depend on the BAA being signed.